# Code review: a file inventory script for Claude Platform on AWS

The script under review calls List Files (`GET /v1/files`) in the beta Files API:

```bash
curl "https://aws-external-anthropic.$AWS_REGION.api.aws/v1/files?limit=5000" \
    -H 'anthropic-version: 2026-10-21' \
    --aws-sigv4 "aws:amz:$AWS_REGION:aws-external-anthropic" \
    --user "$AWS_ACCESS_KEY_ID:$AWS_SECRET_ACCESS_KEY" \
    -H "x-amz-security-token: $AWS_SESSION_TOKEN" \
    -H "anthropic-workspace-id: $ANTHROPIC_AWS_WORKSPACE_ID" \
  | jq -r '.data[] | select(.id | length == 29) | .filename'
```

**Endpoint and credentials: approved.** The regional host, the SigV4 signing string, the key pair given to `--user`, the session token header and the workspace header match the request form for Claude Platform on AWS.

**Page size: change required.** The `limit` parameter, which sets items per page, accepts `1` through `1000`, so `5000` is out of range. Use `limit=1000`, or drop the parameter to get the default of `20`. With more files than fit on one page, the script must also send the returned `next_page` cursor as `?page=` until that field is null.

**ID length filter: remove.** An `id` is unique, but its format and length may change over time, and a check for 29 characters could then discard valid files. Printing `id` next to `filename`, the original name of the upload, would also make each line unambiguous.

**Error handling: add.** The pipeline assumes success. List Files may answer with HTTP status 400 and one of `organization_on_hold`, `cmek_key_network_blocked`, `cmek_key_disabled` or `claude_code_key_creator_not_member` in `error.details.error_code`. General HTTP errors are possible too. Check the status first, and log that code when it is present.